**Q: We've got Claude Code cloud sessions running on our own hosts now, and I'd really like each session to get its own credentials instead of all of them sharing one set. Is there something meant for that?**

Yes, wrapper scripts. In a Claude Code self-hosted environment, they are a way to supply per-session credentials to sessions, where a session is one Claude Code task that a developer started. They belong to the session customization options, alongside lifecycle hooks, on-demand runners, MCP servers, and permissions.

For git in particular, the runner (the program on your hosts that executes sessions) authenticates with credentials your deployment provides, and per-session minted credentials are one of the options. Self-hosted environments are a public beta feature on Team and Enterprise plans, off by default.